Downstream code often needs just one part of a contract summary, such as the rent terms, without the rest. On the Claude API, the way to get there is to have the prompt request that every part be wrapped in its own XML tags. Anthropic's sublease example does this with Claude Opus 5.6, showing `<parties involved>` and `</parties involved>` as a model for the other parts. Code can then extract the parts separately after the response arrives, and all summaries share one layout. Developers can adjust the tag structure to suit their own application.